**`project_tag_keys.retrieve` and `project_tag_keys.list` (Anthropic Python SDK, beta)**

`client.beta.organization.apps.project_tag_keys` is the beta resource for reading an organization's project tag keys. Its `retrieve` method takes a `project_tag_key_id`, sends GET /v1/organizations/apps/project_tag_keys/{project_tag_key_id} and returns one `BetaProjectTagKey`. Its `list` method sends GET /v1/organizations/apps/project_tag_keys and returns a `SyncPageCursor[BetaProjectTagKey]`. These two are the only methods that the SDK reference lists for the keys themselves.

```python
key = client.beta.organization.apps.project_tag_keys.retrieve(project_tag_key_id)
keys = client.beta.organization.apps.project_tag_keys.list(**params)
```